**Bash sandboxing platform requirements in Claude Code**

Bash sandboxing, the Claude Code feature that has the operating system limit where Claude's shell commands write and what they reach on the network, has different prerequisites on each platform:

- **macOS**: it runs with nothing to install.
- **Linux and WSL2**: it needs the `bubblewrap` and `socat` packages. On Ubuntu, check whether an AppArmor profile for bubblewrap is needed as well.
- **Windows**: it runs only in WSL2.